Priya maintains a TypeScript web app and keeps pushing files with messy formatting and type errors she only notices in review. She wants cleanup and checks to happen on their own each time Claude edits a file.

The claude-automation-recommender skill, part of the claude-code-setup plugin in the anthropics/claude-plugins-official repository, answers this with PostToolUse hooks. A hook is an automatic action tied to a tool event, and the skill uses the PostToolUse kind for post-edit actions. It matches each hook to a signal in the codebase:

- Prettier configured: auto-format on edit.
- ESLint or Ruff configured: auto-lint on edit.
- TypeScript project: type-check on edit.
- A tests directory exists: run the related tests.

For Priya's project, a Prettier config and TypeScript files would point to auto-format and type-check hooks. The skill is read-only, so it recommends these hooks without creating them.